Absolute rules kept in an agent's memory files, notes, and instruction files need rewriting before a migration to Claude Fable 5.2, so that each one states its scope and its reason. Cautions whose reason has gone away should be deleted. Such cautions gather over time, and the model itself might have authored some of them. For a system that is already stuck, one option to consider is a restart with trimmed memory and notes.